**Short glossary for Claude Managed Agents configuration**

In the entries below, an agent is the persisted configuration created at `/v1/agents`, and a session is a stateful interaction that references it.

**Control plane.** The relatively static resources: agents and environments (templates for container provisioning). The `ant` CLI manages them from version-controlled files, synced manually or by a CI job.

**Data plane.** Sessions, which are dynamic. The application creates and drives them with the SDK rather than the CLI.

**`metadata`.** An optional object on the agent that holds arbitrary key-value pairs, such as `{"team": "billing"}`.

**`model`.** The required agent field that names a Claude model. It has two accepted forms. The short one is a bare ID string such as `"claude-opus-5-6"`. The long one is an object in which `id` carries the model ID and three keys are optional: `speed`, `effort` and `inference_geo`. An example is `{"id": "claude-opus-5-6", "effort": "high"}`. Fast mode is requested as `{"id": "claude-opus-5-5", "speed": "fast"}` and applies only to a model that has it.

**`multiagent`.** The other optional object on the agent. Subagents, dynamic workflows and the advisor are configured through it.

**`task_budget`.** A feature of the Messages API that is easy to mistake for a Managed Agents setting. It is an advisory allowance measured in tokens, which the model uses to pace its work within a single agentic loop. The platform does not enforce it as a spending cap. The enforced cap in Managed Agents is the session budget, whose amount is written in cents (`"500"` is $5).